Five minutes before a call, a wedding photographer realises she cannot remember where things stand with the couple. She needs their details, what was last said and any open tasks, all in one place. After the call she will want to record what they agreed.

The `contact-card` skill, part of MakeBox AI's Contact Manager for GoHighLevel plugin for Claude, puts everything about one GoHighLevel contact on a single page. That page holds details, tags, owner, notes, tasks, visits, deals and the last message. It is intended for moments when someone asks for everything about a person, so she can name the client in the chat and read the result. The same skill can also add a note to the contact, which it does after approval.